**Glossary: Configuration and Input Terms in Claude Managed Agents**

**Agent.** A persisted, versioned object managed at `/v1/agents`. It holds the model, system prompt, tools, MCP servers and skills, which together give the agent its capabilities and its persona.

**Container.** The isolated compute instance that serves as the workspace for tool execution. It is provisioned according to an Environment and has no API endpoint of its own.

**Conversation.** The exchange inside a session, carried as an event stream that flows both ways. The client sends events in, and the session produces events out.

**Environment.** A template managed at `/v1/environments` that defines the configuration for provisioning containers. The Environment describes the workspace, and the Container is the instance that results from that description.

**Override.** A value for `model`, `system` or `tools` that a session uses in place of the value set on the Agent object. It holds for that one session only.

**Resources.** Files, repos and memory stores supplied to a session. They are attached when the session starts up.

**Session.** A stateful interaction with an agent, managed at `/v1/sessions`. It references an agent ID, an environment and initial instructions.

**Vault IDs.** The references through which a session points to MCP credentials. The MCP servers themselves are part of the Agent's definition, while the credential references belong to the session.

A quick way to use these entries is to ask which object owns a given item. Persona and capabilities belong to the Agent, and container configuration belongs to the Environment. The files to work on, the vault IDs and the running conversation belong to the Session.